When Anthropic has verified the identity of a plugin's developer, the Claude marketplace shows that plugin with a developer tier of Verified. The definition of the tier concerns who the developer is. One plugin holding this tier is a Marketing and Finances listing made by Automations.app, named Ads Reporting & Optimization - Automations.app.